# How to turn on Chat and Cowork unified in Claude Enterprise

Chat and Cowork unified is the setting that enables the unified Claude experience, which merges Chat and Cowork for Claude Enterprise organizations. An Owner or Primary Owner turns it on. Organizations using zero data retention for Claude Code, the HIPAA-ready configuration, or customer-managed encryption keys can't use it yet.

1. **Confirm the two prerequisites.** Chat must be on, and so must Cloud code execution and file creation. Neither Cowork nor Cowork in the cloud has to be enabled.
2. **Set aside members who should wait.** The organization-wide switch reaches everyone on a built-in role. For a limited release, first go to Organization settings > Roles and move the other members to a custom role that has the setting off.
3. **Turn on the setting** in Organization settings > Capabilities.
4. **Add members in waves** by syncing role membership through SCIM.
5. **Handle mobile separately.** Admins can't yet restrict mobile access to selected roles, although they can block mobile access through their identity provider.

**If you do nothing.** The experience turns on by default on the date given in your general availability email. To opt out for now, select Keep disabled in Organization settings > Capabilities.

**What to tell members.** Most scheduled tasks continue to run without changes. A scheduled task that uses files or tools on a member's computer needs that computer on and the Claude desktop app open. Session history carries over, and sessions that were run locally remain on the computer where they ran.